To keep things tidy, the developer at a vending-machine operator planned to put `mcp__` in front of every operation coming from the company's MCP (Model Context Protocol) server. The server's own labels include `sales.daily` and `refill list`. All of these are meant to become custom tools, which the operator's own worker code runs, on a Claude Managed Agents agent (beta).

The plan fails on two counts. The prefixes `mcp__` and `ant__` are reserved, so no custom tool `name` may start with either. A name is also limited to letters, digits, underscores, and hyphens, from 1 to 128 characters, which rules out both the dot and the space.

| Planned name | Problem | Valid name |
| --- | --- | --- |
| `mcp__restock` | reserved prefix | `vending_restock` |
| `sales.daily` | dot | `sales_daily` |
| `refill list` | space | `refill-list` |

Each replacement must also be unique within the agent and match what the worker registers.